**Q: Our team keeps staging and production in separate Claude API workspaces. Will a single `ant auth login` let me see both?**

No. The token that an interactive `ant auth login` issues is bound to one organization and at most one workspace, and the Claude API shows only the resources belonging to that workspace. With the `ant` CLI, Anthropic's command-line tool for the API, working across workspaces means keeping one named profile per workspace. A profile is a saved set of settings and tokens.

```sh
ant auth login --profile staging
ant auth login --profile production
ant --profile staging models list
```

Choose the matching workspace in the browser picker during each login, then select the profile for whichever workspace you need.